**What does IDC Quanta give Claude for markets, products and vendors?**

The IDC Quanta connector, which links Claude to IDC's research library, covers these with 12 tools under the `techleader` prefix. Its Claude marketplace listing names eight "get" tools:

- `techleader_get_market`
- `techleader_get_market_requirements`
- `techleader_get_market_vendor_details`
- `techleader_get_market_vendor_ratings`
- `techleader_get_product`
- `techleader_get_vendor`
- `techleader_get_vendor_info`
- `techleader_get_vst_data`

It also names four "list" tools:

- `techleader_list_market_categories`
- `techleader_list_markets`
- `techleader_list_products`
- `techleader_list_vendors`

The `techleader` group is the largest of the connector's four tool groups and accounts for half of its 24 tools. The remaining tools use the prefixes `qda`, `search` and `document-download`.